`Metric.kind` accepts one of three strings in a hillclimb/v2 `state.json`, and each one changes how the hillclimb eval report presents that grading criterion.

```ts
kind: "binary" | "float" | "judge"
```

With `"binary"`, the result renders as a percentage together with n/N. With `"float"`, it renders as mean±sd, the mean with its standard deviation. With `"judge"`, the result is a float score, and every rep (one repetition of a case) has an `explanation` alongside it.